**How Claude vision inputs are tokenized**

Vision inputs on the Claude API are tokenized by pixel area, at roughly one token per 28×28 patch. Cost therefore follows resolution and not information content: two images with the same dimensions use about the same number of tokens, however much detail each holds. Images and PDFs should be downscaled before sending, to the resolution that the task needs. A safe default is 1280×720, which caps an image near 1,200 tokens. The current formula can be verified in Anthropic's Vision documentation.